After a rebuild, a litigation paralegal at a medical device maker is asked by her supervising attorney which parts of the case timeline are different from last week's copy. She needs to know what kinds of change to expect.

When a matter's `chronology.md` already exists, the /chronology skill in the litigation-legal plugin (Anthropic's anthropics/claude-for-legal repository on GitHub) has Claude compare the rebuilt chronology with the earlier version. That diff covers three categories. New events are those that have appeared since the last build. Modified entries are existing events that have gained new sources, such as a meeting now also backed by another document. Removed entries are the third category; the skill describes them as rare and tells Claude to note why each one was removed. The paralegal can report the changes under those three headings.